Deal Terms & Structure (part VI) and Returns Analysis (part VII) each take 1 page in the investment committee memo format of the ic-memo skill in anthropics/financial-services. The first covers enterprise value and implied multiples, sources & uses, capital structure/leverage and key legal terms. The second presents base, upside and downside scenarios, with IRR (internal rate of return) and MOIC (multiple on invested capital) across them, plus the key assumptions driving returns and a sensitivity analysis.